**Add Them** is the button Slack shows when `@Claude connect` is sent in a channel that Claude hasn't been invited to. It comes with a notice that Claude isn't in the channel. During setup of Claude Tag (Claude working in Slack channels, on Team and Enterprise plans), the Slack workspace admin clicks the button and then sends `@Claude connect` a second time to get the pairing code.